**The `modelcontextprotocol/servers-archived` repository**

`modelcontextprotocol/servers-archived` is the GitHub repository that holds archived example servers for the Model Context Protocol (MCP). The servers in it are no longer actively maintained, and they are provided for historical reference only. It is separate from `modelcontextprotocol/servers`, which is the repository for the current official MCP reference servers.